**Can I run a project-wide find and replace from `OfContainers` to `OfContainer` after updating to the latest Anthropic Go SDK?**

No, a blanket replacement can break working code. In the latest version of the Go SDK, `OfContainers` becomes `OfContainer` only in the beta unions. `MessageCreateParamsContainerUnion` keeps `OfContainers`, so any place that sets the field on that union must stay as it is.

Check which union each use belongs to, and rename only the beta ones. The installed version matters too: v2 is the major version for Claude API version 2026-10-21, and its older releases keep the `s` in the beta unions. If Go reports `undefined` or `unknown field`, try the other spelling.